**A teammate told me Claude's structured outputs are beta-only in Go. We stick to stable APIs in our service, so are we locked out?**

You aren't. Structured outputs, the feature that makes Claude answer in JSON following your schema, is stable. What's in beta in the Go SDK is one convenience: handing over a Go struct as the schema. That path goes through `client.Beta.Messages.New`, where the SDK generates the schema from the struct and unmarshals the response into it.

The stable method, `client.Messages.New`, works with structured outputs too, provided you pass a raw JSON schema instead of a struct. So the choice in Go is a struct with `client.Beta.Messages.New`, or a raw JSON schema with `client.Messages.New`. A service limited to stable APIs should take the second option.